**Q: What happens to Claude Code plugin analytics if the server rejects the upload?**

Claude Code's built-in `telemetry` mod sends its rows in batches to the event-logging ingest. When the ingest refuses a batch with a server error, a timeout or a rate limit, the mod tries that batch once more. If the ingest still refuses, the batch is dropped. A batch is also dropped when the session has no first-party credential to send it with. Each of these outcomes is written as one line in the debug log, so that is the place to look to learn whether a batch was retried or dropped.